**`JsonOutputFormat` or `JSONOutputFormat`? I've seen both.**

*Is one of them a typo in somebody's blog post?*

Neither is a typo, since the spelling depends on the Claude SDK. This class describes the JSON format for structured outputs, where Claude's response follows a schema you provide. PHP capitalizes all of "JSON" and builds the object with `with()`. Rust capitalizes only the "J" and uses `new()`:

```php
$format = JSONOutputFormat::with(schema: $schema);
```

```rust
let format = JsonOutputFormat::new(schema);
```

In those lines the schema is an associative array in PHP and a `json!({...})` value in Rust. Ruby sidesteps the question, because a raw-schema request there can use a plain hash in place of a class:

```ruby
output_config: { format: { type: "json_schema", schema: schema } }
```